**Finding everything an agent did for one typesetting task**

A small publisher runs a Claude Managed Agents typesetting agent in a self-hosted sandbox, where its own machines run the tools. When one job produces a broken layout, the developer wants all the related activity in one place.

With Anthropic SDK tracing set up in the worker's process, look for the `anthropic.environment.work` span. The environment worker in the Python, TypeScript, and Go SDKs creates one for each work item. Under it, the worker groups a span for every tool that it runs and every request that it sends.

The tree continues into the Claude API. When the worker sends a tool result, the API span for that request is nested under the request's SDK span, so the developer can follow a tool run, the submission of its result, and the API's side of that submission.